**Fast failures don't help an MCP server pass a load gate**

Calls that fail immediately are very quick, and counting them would pull latency percentiles down and push calls per second up. The MCP Inspector leaves them out when it checks speed limits in a load test, using successful calls alone. With zero successes no latency figure exists, which is treated as a failure and not a pass. This rule governs the latency flags `--load-max-p50`, `--load-max-p95` and `--load-max-p99`, and `--load-min-throughput` likewise counts successes only.